**Why the first request after a model switch gets no cache hits**

A Claude Code request that re-reads the entire conversation without a single cache hit is expected right after a change of model. Prompt caches are separate per model, and what one model cached is not available to another. This happens when you get past `You've hit your Opus limit` or `You've hit your Sonnet limit` by picking a model outside that family with `/model`.